Claude Sonnet 4 and Claude Opus 4 were released together on May 22, 2025, and Anthropic introduced both as its latest models at the time, with extended thinking capabilities. A little over five weeks later, on June 30, 2025, Anthropic announced the deprecation of an earlier Opus model on the Claude Platform, Claude Opus 3.